# Configuration review: a plan to keep Claude off company servers

**Proposal under review.** An Enterprise admin wrote: "We haven't set up Claude Science, so SSH isn't active. As a precaution we'll turn off **Computer access**."

**Finding 1: the premise is wrong.** On Team and Enterprise plans outside HIPAA organizations, SSH is on by default whether or not Claude Science has been set up. If the organization uses **Chat and Cowork unified** or Cowork in the cloud, a member who adds an SSH connection in the Claude desktop app's **Code** tab can let Claude use that machine in chats and tasks.

**Finding 2: the precaution falls short.** Turning off **Computer access**, for the organization or for a role, isn't enough to block SSH in the desktop app. For chats and Cowork tasks, turn off **SSH in chats**, if you have it, in **Organization settings > Capabilities**. Once Claude Science is set up, the same setting appears as **SSH** in **Organization settings > Claude Science**. Claude Code's desktop sessions need another step: turn SSH sessions off in managed settings.

**Finding 3: SSH is one of two routes.** To keep Claude Science off servers and clusters, both **SSH** and **Remote Control** under **Remote compute** must be off. **SSH** also applies to the standalone app.

**Finding 4: app versions matter.** Desktop app versions older than 18.57950.2 ignore the **SSH** setting, and they also ignore any limit on SSH by role, so have those members update. A role limit still covers chats and Cowork tasks now that the standalone Claude Science app has closed, provided the app was turned on when it closed. In HIPAA organizations, or behind a proxy that changes or removes standard browser headers, members need 20.35637.0 or later, once available, for that limit to apply.